**I noticed a `commit-and-pr.md` file in the claude-code-action repo. It just has Claude commit and open a PR without checking anything first, right?**

No, the checks come first. The command file `.claude/commands/commit-and-pr.md` in the anthropics/claude-code-action GitHub repository, which holds the Claude Code action for GitHub pull requests and issues, contains this instruction:

```
Let's commit the changes. Run tests, typechecks, and format checks. Then commit, push, and create a pull request.
```

Claude is told to run three kinds of checks: the tests, the typechecks and the format checks. After those, it commits the changes, pushes them and creates a pull request. The word "Then" fixes the order, placing verification ahead of the commit, the push and the pull request.